An IT administrator at a consulting firm has been asked to write a short inventory of what a slide-making add-on for Claude exposes before colleagues start using it. He needs a count and a sense of how the pieces are organized.

The Zoho Show plugin's Claude marketplace listing shows 24 tools. One of them, `createPresentation`, stands alone. The other 23 share the prefix `createSdkPresentation` and sort into three groups by the word that follows it:

- Anchoring: 5 tools, such as `createSdkPresentationAnchoringAlign`
- Data: 3 tools, such as `createSdkPresentationDataUpdate`
- Slide: 15 tools, such as `createSdkPresentationSlideTextEdit`

His inventory can therefore record 1 + 5 + 3 + 15 = 24 tools for Zoho Show.